**Different token limits for requests in the same batch?**

*Some of my prompts need short answers and some need long ones. I was told a Claude message batch has one shared config, so do I have to split them into two batches? Using C#.*

There's no need to split them, because those settings are per request. In the Anthropic C# SDK, `Model`, `MaxTokens` and `Messages` go inside each request's own `Params` object. `CustomID` sits beside `Params` on the entry in `BatchCreateParams.Requests`, not inside it.

```csharp
Requests =
[
    new()
    {
        CustomID = "short",
        Params = new()
        {
            Model = "claude-opus-5-6",
            MaxTokens = 256,
            Messages = [new UserMessageParam { Content = "Name a color" }],
        },
    },
    new()
    {
        CustomID = "long",
        Params = new()
        {
            Model = "claude-opus-5-6",
            MaxTokens = 1024,
            Messages = [new UserMessageParam { Content = "Describe a sunset" }],
        },
    },
],
```